**Q: I'm defining typed models for Claude Tag API responses. Do workspaces and channels share a shape?**

At the top level, yes. In the Claude Tag API (beta, Claude Enterprise only), Slack workspace objects and Slack channel objects both contain `type`, `id`, `slack`, `settings`, `sources`, `created_at`, and `updated_at`.

The `settings` and `sources` objects use the same six keys: `enabled`, `instructions`, `model`, `environment_id`, `guest_policy`, and `reply_mode`. Allow for `null` in them.

Differences show up in the values. `type` is `slack_workspace` or `slack_channel`, and `slack` holds only `workspace_id` for a workspace but adds `channel_id` for a channel. Also, `instructions` is text under `settings` and a list of entries under `sources`.